Most clients of a data-labeling company use its finished app, but one mapping startup buys Claude API access from it and writes its own integration. A Java developer asks whether the operations admin can set up both kinds of client by hand.

For Enterprise Frontier Safeguards (EFS), a customer's user profile can be created and marked as eligible in two ways: in the Claude Console by an Organization Admin, or with the API. Either works for the app clients.

The mapping startup is the exception. For a customer who buys API access from the platform, the profile is created with the API, because the Console can't set `access_type`. The developer will find that field as `accessType` in the Java SDK, the same name that PHP uses, while C# and Go call it `AccessType`.